# How to fill in the recurrence fields of a claude-for-manufacturing NCR

These steps follow version 4 of the nonconformance report (NCR) contract in the claude-for-manufacturing plugin. The `ncr-writeup` skill emits the report and `root-cause-capa` reads it. A CAPA is a corrective and preventive action, the fix recorded for a problem.

1. **Search while the NCR is being written.** Do not wait for someone to ask. The contract gives the reason plainly: the moment of detection is the only moment anyone is looking. Set the required boolean `history_searched`.

2. **Count the earlier reports.** The required integer `prior_ncrs_found` holds the number of prior NCRs that the search found on the same part, defect, process or supplier. Record that number whatever value `recurrence` ends up with. Leave out any NCR whose part label failed the dataset's NCR-to-work-order check.

3. **List the matches.** Each object in `related_records` gives the record's ref, its date, what matched and whether the fix held. This field is marked Degrades rather than Required.

4. **Choose a `recurrence` value.** The required enum allows `first_occurrence`, `recurrence_prior_capa_held`, `recurrence_prior_capa_failed` or `no_searchable_history`. This field judges whether a fix held, while the count from step 2 says whether the problem has happened before.

5. **Handle prior NCRs that have no CAPA records.** With nothing to judge, set `recurrence` to `no_searchable_history`, keep `prior_ncrs_found` above zero, and state both points in the report. The contract's sample wording is "4 prior NCRs on this part; no CAPA records, so whether a fix held cannot be judged."